**Why unguided AI frontends look alike**

Anthropic published "Improving frontend design through Skills" on claude.com on November 12, 2025, as a set of best practices for building richer, more customized frontend design with Claude and Skills. The article begins with an observation: a large language model asked to build a landing page with no guidance will almost always produce Inter fonts, purple gradients on white backgrounds and minimal animations.

Anthropic names the cause distributional convergence. When a model samples, it predicts tokens from statistical patterns in its training data. Web training data is dominated by safe design choices, the ones that work universally and offend no one. Absent direction, Claude draws from this high-probability center, so the result is the familiar default look.

The sameness has a cost for developers of customer-facing products. In Anthropic's account, the generic aesthetic undermines brand identity and makes an AI-generated interface immediately recognizable, and dismissible.

The article's answer rests on steerability. Anthropic described Claude at the time as highly steerable with the right prompting, and reported that results improve immediately after instructions such as "avoid Inter and Roboto" or "use atmospheric backgrounds instead of solid colors." It treats this sensitivity as a feature, because it lets Claude adapt to different design contexts, constraints and aesthetic preferences. The difficulty is volume: the more specialized a task, the more context it needs. Effective frontend guidance covers typography principles, color theory, animation patterns and background treatment, and on each of these it has to say which defaults to avoid and which alternatives to prefer.